Why leave the old server running after a maintenance window has already started? In self-hosted Claude Managed Agents, sandboxes can still hold memory store files that aren't saved. If you take the server down first and stop those sandboxes afterward, the unsaved files are lost. An upgrade on Kubernetes or Docker Compose therefore opens by stopping running work, and the sandboxes are stopped while the server remains available.